Long-lived connections get recycled now and then by the hosting provider of a genealogy research site. When that happens mid-answer, the family-history summary stops typing. The developer hopes that a helper agent's own stream might be more forgiving than the main one and resend the lost words on reconnect.

Neither stream does. In Claude Managed Agents, event deltas (beta, header `managed-agents-2026-04-01`) are incremental pieces of response text delivered only to the connection that opted in, and only while it stays open. Reconnecting replays nothing, and the rule is identical for both endpoints:

- Session-level stream: `GET /v1/sessions/{session_id}/events/stream`
- Session thread stream: `GET /v1/sessions/{session_id}/threads/{thread_id}/stream`

The new connection also gets no deltas for an event whose model request began before it opened. The site should pass `event_deltas[]` again on the new connection, since the opt-in is per connection, and take the interrupted summary from the buffered `agent.message`.